**`action` in Update Bundle Domain**

`action` is an optional body parameter of Update Bundle Domain, the Claude API's beta endpoint for editing a Claude Tag Bundle's network rule. It sets what happens to the requests the rule matches: `{"type": "allow"}` lets them through and `{"type": "block"}` refuses them. A request that changes `action` must also send `ports`, `methods`, and `path_patterns`, which are fields of `match`.

```json
{
  "action": {"type": "allow"},
  "match": {
    "ports": [443],
    "methods": ["GET", "HEAD", "OPTIONS"],
    "path_patterns": ["^/docs(/|$)"]
  }
}
```